**Q: Need a copy-paste way to mint the CA for a Claude Enterprise MCP tunnel, "Your own CA" path, Docker Compose. Any gotchas?**

Run this with OpenSSL 3 in a new, empty directory:

```bash
(umask 077; openssl req -x509 -newkey ec -pkeyopt ec_paramgen_curve:secp384r1 \
  -pkeyopt ec_param_enc:named_curve -nodes -sha384 -days 1825 -keyout ca.key -out ca.crt \
  -config <(printf '%s\n' '[req]' prompt=no distinguished_name=dn x509_extensions=ca \
    '[dn]' 'CN=MCP Tunnel CA' '[ca]' basicConstraints=critical,CA:TRUE,pathlen:0 \
    keyUsage=critical,keyCertSign,cRLSign subjectKeyIdentifier=hash))
```

It produces `ca.key` and `ca.crt` for a certificate authority (CA) on the `secp384r1` curve. The gotcha is scope: this CA is for that tunnel alone. Your company CA must stay out of the deployment, because the CA key is readable by anyone who can read `data/` on Docker Compose or the namespace's Secrets on Kubernetes.